`EnvironmentWorker` exists in just three Anthropic SDKs: Python, TypeScript, and Go. In Claude Managed Agents (beta), it is what serves wrapped Model Context Protocol (MCP) tools, meaning server tools declared on the agent as custom tools, from a self-hosted sandbox. On starting, the worker connects to the very server whose tools the agent declares. It then holds a single MCP session open for as long as the worker runs.